**Deciding which pod tokens count**

Many workloads share the EKS cluster of an online furniture store, yet only the pod that writes product descriptions should reach the Claude API.

A federation rule in Workload Identity Federation (WIF) makes that selection. Its `match` block checks two things in the token. The first is the Kubernetes `sub` claim, shaped as `system:serviceaccount:<namespace>:<service-account-name>`. The second is the audience, which must be Anthropic's:

```json
"match": {
  "subject_prefix": "system:serviceaccount:inference:inference-worker",
  "audience": "https://api.anthropic.com"
}
```

The pod has to project a dedicated service-account token carrying that audience:

```yaml
volumes:
  - name: anthropic-token
    projected:
      sources:
        - serviceAccountToken:
            audience: https://api.anthropic.com
            expirationSeconds: 600
            path: token
```

Don't reuse the default token injected by IAM roles for service accounts (IRSA). Its audience is `sts.amazonaws.com`, and it exists for AWS API calls.